Group-based Claude Code settings, the Enterprise feature that gives each group of members its own server-managed configuration, carry a restriction on model limits. Any model limits set for a group apply only in local sessions. An Owner configuring a group should therefore not expect those limits to take effect in sessions that are not local.